**I've been running the commercial-legal plugin with matter workspaces and am thinking of turning cross-matter context on. What changes once I do?**

With the `Cross-matter context:` flag set to `on` in the practice-level CLAUDE.md, reading across matter folders becomes allowed, but only on request. The matter-workspace skill in the commercial-legal plugin (anthropics/claude-for-legal) says a skill may read files across matter folders only when the user explicitly asks it to. Its example of such a request is "compare our position on liability caps across the last five vendor matters". Ordinary work stays scoped as before: even with the flag `on`, the default is to load only the active matter unless you ask for a cross-matter view.